**What login do I use for the console on my own server?**

*First time doing this! I restarted my self-hosted Claude Managed Agents Compose stack with the mock sign-in provider, but I never created a user. Which URL do I open, and who do I log in as?*

The mock provider comes with a demo administrator named **alice**. On the same machine that runs the stack:

1. Open `http://127.0.0.1:8400/` in a browser.
2. Click **Continue with SSO**.
3. Select **alice**.

The address is the server's port, 8400, even though the mock setup also needs port 8080 to be free. Treat this login as a demo: the mock provider gives an administrator's token to anyone who reaches it, so use it with throwaway data only.